**Setting a legal team's priorities each morning**

Prioritizing a day by urgency and deadlines requires knowing what came in overnight and what is coming due. Anthropic's Legal Productivity Plugin, built for in-house legal teams, gives counsel that picture in one summary. It pulls together upcoming deadlines, calendar entries calling for legal prep, compliance questions and overnight contract requests. Counsel gets it by starting the morning with the command `/brief daily`.